Before a replaced workspace API key on Claude Platform is removed for good, the integration should be shown to work without it. The way to check is to stop the old key with an action that can be undone, watch that requests go on succeeding with the new personal or service account key, and then remove the old key permanently. In the Claude Console, those actions are **Disable** followed by **Delete**, both found on the API keys page at `platform.claude.com/keys/api-keys`.